A developer who reaches Claude through the `InvokeModel` API or the `Converse` API, and who works with AWS event-stream encoding, is using Amazon Bedrock's `bedrock-runtime` endpoint. Someone coming from the Claude API should expect small differences, because going through Bedrock is not quite the same as calling the Claude API directly. Both of those AWS APIs belong to `bedrock-runtime`.